Mei, a freelance translator, noticed that Claude for Android wasn't showing the latest features, so she set out to get a newer version. She opened the Google Play Store app, tapped the profile icon at the top right, and tapped "Manage apps & device." Now she is looking for a button beside Claude's name and hasn't found one yet.

She is one tap short of it. On the "Manage apps & device" screen, she should look under Updates available and tap "See details." That leads to the "Update" button next to Claude for Android. Tapping "Update" is the fifth and last step of the manual update, so Mei has nothing further to select in the Google Play Store app after that.